Building a spreadsheet, a shared board or a dashboard as a Claude artifact takes a paid plan, meaning Pro, Max, Ultra, Team or Enterprise. The spreadsheet kind is named Claude Sheets and is in beta. Shared boards are Claude Whiteboards, which is in beta too. Dashboards belong to Claude Data. For Team and Enterprise members, the organization's owner controls which of these kinds are turned on for them.